Which cluster does Claude end up managing when it works through kubectl, the Kubernetes command-line tool? With one plugin from the Claude marketplace on claude.com, the answer is set by the current kubectl context, because the connection to that context happens automatically. The kubeconfig file that holds the contexts is read from `~/.kube/config` by default. The plugin that behaves this way is the Kubernetes MCP Server.